A nonprofit treasurer cannot afford more developers and asks how much more the current ones could deliver with AI help. Adalat AI reported productivity gains of 50–200% with Claude Code in Anthropic's case study, and the figure depends on the team. Its rapid prototyping team saw gains of up to 200%, moving at the pace of a team three times its size. The core platform and engineering teams, which maintain and develop the product running in 20% of all courts in India every day, saw around 50%. CTO Arghya Bhattacharya said: "For a philanthropy-funded nonprofit, that's an extraordinary multiplier on donor dollars." His reasoning was that a nonprofit is constrained in how many engineers it can hire, so raising productivity per engineer is "a huge resource optimization."